**Does a thinking request to Claude Opus 5.6 need a beta header?**

No beta header appears in it. Posting to `https://api.anthropic.com/v1/messages` takes `Content-Type: application/json`, the API key in `x-api-key`, and `anthropic-version: 2026-10-21`. Everything about thinking is expressed in the JSON body, alongside `max_tokens` and `messages`. The body below asks Claude Opus 5.6 for high effort and a summarized display, in the mode called adaptive thinking:

```json
{
  "model": "claude-opus-5-6",
  "max_tokens": 16000,
  "thinking": {"type": "adaptive", "display": "summarized"},
  "output_config": {"effort": "high"},
  "messages": [{"role": "user", "content": "Write a haiku"}]
}
```